A developer at an online tutoring company keeps hearing that lessons start late. Students join a video call and only then discover that a microphone is not picked up or that the connection is too weak to hold a conversation. She wants a way to check these things on the web before the lesson begins.

The tool that fits is the Zoom Probe SDK. The probe-sdk skill in the partner-built Zoom plugin, part of Anthropic's knowledge-work-plugins repository on GitHub, describes it as a web diagnostics SDK. According to that skill, it validates three things: media devices, network quality and browser capability. It is used before meeting or session workflows, which is the moment she cares about.

To get started, she opens the skill's `SKILL.md` for full documentation and navigation. The skill's overview also links to a Diagnostic Page Pattern example at `examples/diagnostic-page-pattern.md`.